To make some marketplace plugins follow releases instead of upstream HEAD, the calling repository commits a JSON file of the form `{"releases-only": ["name", ...]}` and passes its path, relative to the workspace root `$GITHUB_WORKSPACE`:

```yaml
          tracking-config: .github/bump-tracking.json
```

Add the file and this setting in one PR, because a set path whose file is missing or malformed makes the entire run fail. Leaving the setting empty, its default, keeps all entries on HEAD. The setting is the `tracking-config` input of `bump-plugin-shas` in anthropics/claude-plugins-community.